**Whose keys does the second cleanup pass cover?**

*Claude Managed Agents, `limited` cloud sandbox. Other organizations' keys are gone. I hear there's another round. Scope?*

It covers two groups of keys. The first group belongs to the session's organization, meaning the organization that runs the session. The second belongs to your trusted organizations, the ones an admin added under **Trusted organizations for sandboxes** on the Claude Console's Security page.

The migration of Claude API calls out of `limited` sandboxes in Claude Managed Agents (beta) leaves both groups in place, so they are handled as a separate job. Both get the same treatment: move the calls that still use them out of the sandbox, and remove the keys, including any that are in a vault.